A freelance translator works on a Mac and copies dozens of phrases a day. She keeps them in Paste, where her clipboard history and pinboards live, and she wants Claude Desktop to reach that material so that she can stop pasting it into the chat by hand.

Pasteapp, a plugin in the Claude marketplace, covers this case. It is a local MCP server bridge for Paste, which means it is the link between Paste and her AI tools. Its listing says that it gives Claude Desktop, Claude Code, Cursor, Codex and other AI tools access to the user's Mac clipboard history and pinboards.

To get it, she opens the listing at https://claude.com/marketplace/plugins/pasteapp and chooses "Add to Claude", which opens in a new tab. If she later works in Cursor or Codex, those tools are named in the Pasteapp listing too.